The manifest is the place for an `otlp_resource_attributes` value that all Claude for M365 users share. This taskpane URL labels everyone's OpenTelemetry spans with an environment, and writes `&` as `&amp;` because the manifest XML requires it:

```text
https://pivot.claude.ai/?gateway=1&amp;m=excel3p-1.0.0.1&amp;otlp_endpoint=https://otel-collector.example.com&amp;otlp_resource_attributes=deployment.environment=prod
```

Anything after `?` is sent by the browser to `pivot.claude.ai` on every load of the add-in. When a value names a person or team, place the key after `#` instead. Under a Claude account sign-in the key is ignored.